# How a Claude Code plugin manifest combines declared components with default files

The manifest of a Claude Code plugin is the file `.claude-plugin/plugin.json`. Three of its keys, `hooks`, `mcpServers` and `lspServers`, accept either paths or inline configuration, and each one has a default file that Claude Code also reads.

**Hooks.** The `hooks` key takes a path to a `.json` file, an inline object shaped like `hooks` in `settings.json`, or an array that mixes the two. If the plugin has a `hooks/hooks.json` file, Claude Code merges the declared hooks with it.

**MCP servers.** The `mcpServers` key, which configures Model Context Protocol servers, accepts the most shapes: a `.json` file path such as `"./mcp/servers.json"` (read as an `mcpServers` map), an MCP bundle path, an MCP bundle URL, an inline map, or an array mixing these. An inline map uses server names as its keys:

```json
{
  "mcpServers": {
    "deploy-api": {
      "command": "node",
      "args": ["${CLAUDE_PLUGIN_ROOT}/server.js"]
    }
  }
}
```

Loading starts with `.mcp.json` at the plugin root and continues through the declared shapes in order. When a name appears twice, the later declaration replaces the earlier one, so the `deploy-api` entry above would replace a `deploy-api` server in `.mcp.json`.

**Language servers.** The `lspServers` key follows the same ordering with a different default file. Claude Code reads `.lsp.json` at the plugin root first, then each declared config in order, and a later server name replaces an earlier one. Its accepted values are a `.json` file path, an inline map from server name to config, or an array of either.

| Key | Default file | How declarations combine |
| :- | :- | :- |
| `hooks` | `hooks/hooks.json` | Merged |
| `mcpServers` | `.mcp.json` | Loaded after it; later name replaces earlier |
| `lspServers` | `.lsp.json` | Loaded after it; later name replaces earlier |